**`find_standards_progression_from_standard` and ELA**

`find_standards_progression_from_standard`, a Learning Commons Knowledge Graph (KG) tool, does not return data for English Language Arts standards. The `k12-lesson-differentiation` skill in anthropics/k12-teacher-skills therefore instructs Claude not to call it for ELA. Prerequisite and forward standards are taken from knowledge of CCSS vertical alignment for the appropriate strand, such as the parallel standard in the prior grade and in the next grade. The teacher plan then carries this footer note: "Standard text retrieved from the Learning Commons KG. Prerequisite and forward standard grounding reflects CCSS [strand] vertical alignment."